**Q: I thought Claude could only see what I paste or attach in a chat. My audit folder sits on my computer and is a mix of PDFs, Word files, spreadsheets and scanned pages. Do I need to convert them all?**

No conversion is needed for those formats. In Claude Desktop, the Claude desktop app, Claude can work directly with your local files. Point it at the folder and it can read everything inside, including PDFs, Word docs, spreadsheets, and scans. For audit prep with Claude Cowork, that means a policy in Word, a contract saved as a PDF, a log in a spreadsheet, and a scanned record can all stay in the same folder, in their current formats, and Claude reads them there.